Every event fails in the homemade checker that a podcast-transcription company's developer wrote to confirm his exported access events against Anthropic's signed record. His code serializes each event with his language's ordinary JSON encoder before hashing, and the result never reproduces the signed root hash.

The serialization step is a place to look. In the Access Transparency transparency log, each new event becomes a leaf, an entry in the log's Merkle tree, and leaves are canonicalized with RFC 8785, the JSON Canonicalization Scheme (https://www.rfc-editor.org/rfc/rfc8785). The log is a beta part of Access Transparency, available to eligible customers through the Compliance API.

His verifier should apply RFC 8785 when it rebuilds a leaf. It must also account for the leaf version, the entry's first byte, which says which set of fields the leaf commits to. To cross-check, he can run the same export through `axt-verify events FILE`, using Anthropic's open-source verifier.